`sync_status`, a read-only attribute of the `anthropic_beta_plugin_marketplace` data source in the Anthropic Terraform provider, gives the outcome of a plugin marketplace's most recent synchronization. Its named values are `success`, `in_progress`, `failed_content`, `failed_transient`, `failed_auth` and `failed_limits`. The attribute is null until a synchronization is first attempted, which makes it always null for a `manual` marketplace, one whose Plugins are uploaded.

```hcl
data "anthropic_beta_plugin_marketplace" "example" {
  marketplace_id = "marketplace_..."
}

output "sync_outcome" {
  value = data.anthropic_beta_plugin_marketplace.example.sync_status
}
```